Humach, a customer experience solutions provider that uses Claude in Amazon Bedrock, said it plans to expand its use of Claude and other AI technologies to enhance its mAI Pilot platform. At the time of the Claude case study on the company, Humach was exploring three advanced features: AI-powered testing and evaluation of its own systems, deeper sentiment analysis, and sophisticated content generation.